**Tool use ID in Claude Agent SDK hook callbacks**

The tool use ID is the second of the three arguments that a Claude Agent SDK hook callback receives. It correlates the `PreToolUse` event, fired when a tool call is requested, with the `PostToolUse` event, fired when that same call succeeds. Its type is `str | None` in Python and `string | undefined` in TypeScript, so a callback should allow for the value being absent.

```python
async def trace(input_data, tool_use_id, context):
    print(input_data["hook_event_name"], tool_use_id)
    return {}
```